Nearly every product description passes the automated review at an online furniture shop, yet shoppers keep reporting wrong dimensions. The merchandiser finds that the reviewing agent was simply told to check whether each description is good. Anthropic's April 2026 article on multi-agent coordination patterns explains this failure of the generator-verifier pattern, in which one agent produces output and another evaluates it. The verifier is only as good as its criteria, and one told only to check whether output is good will rubber-stamp the generator's work. Anthropic says teams most often fail by implementing the loop without defining what verification means, which "creates the illusion of quality control without the substance." It calls this the early victory problem. The fix is to give the verifier explicit criteria, for instance that each dimension must match the shop's product records.